**Q: My custom skill ZIP keeps failing when I upload it to Claude. What usually causes that?**

Custom skills are uploaded in Customize > Skills as a ZIP file containing the skill folder, and there are four common reasons for an upload to fail:

- The ZIP file exceeds the size limits.
- The skill folder's name doesn't match the skill name.
- The required `skill.md` file is missing.
- The skill name or description contains invalid characters.

Compare your package against each item. For instance, if you renamed the skill but left the folder under its old name, make the two match, zip the folder again, and retry.